A staking operations manager finds addresses beginning with `osmo1` and `stake1` in a counterparty export from TRES Finance, plus one starting with `L`, and wants to know how far to trust the network shown for each. The `tres-export-3rd-party-contacts` skill in the TRES Finance plugin assigns networks from address format as a best-effort heuristic. Its prefix rules send `cosmos1` to Cosmos, `osmo1` to Osmosis and `terra1` to Terra. Both `addr1` and `stake1` mean Cardano, and `bnb1` means BNB Beacon Chain. The manager's first two addresses are therefore labelled Osmosis and Cardano. The third falls under a weaker rule: addresses starting with `D`, `A`, `L`, `M` or `ltc1` and running 26–35 characters are labelled Litecoin/Dogecoin, and the skill explicitly marks this one as a best guess.